Moving a project from Claude Opus 4.1 to Claude Opus 4.8 means switching to a different document for model details, from https://www.anthropic.com/claude-opus-4-1-system-card to https://www.anthropic.com/claude-opus-4-8-system-card. Claude Opus 4.5, Claude Opus 4.6 and Claude Opus 4.7 are also written up individually, at https://www.anthropic.com/claude-opus-4-5-system-card, https://www.anthropic.com/claude-opus-4-6-system-card and https://www.anthropic.com/claude-opus-4-7-system-card. These five documents are system cards, each titled after its model, as in Claude Opus 4.7 System Card.